The setup guide for a radio station's playlist-notes generator has grown three separate branches: one for the producer's Mac, one for the Linux box in the studio, and one for an intern who runs Linux inside Windows. Nobody has written down how to upgrade.

A single line installs `ant`, the Claude API's command-line tool, in all three places, since the install script supports macOS, Linux and Windows Subsystem for Linux (WSL):

```bash
curl -fsSL https://platform.claude.com/install/ant.sh | sh
```

The upgrade instructions are that same line. A curl installation of `ant` is updated by running the install command again. Afterward, `ant --version` checks the installation. The guide needs one extra note for the intern: whoever signs in with the CLI inside WSL should also run their code there, so that it finds the sign-in.